Roughly half of sampled usage went to tasks that belong to many jobs but seldom form the core responsibility of the person doing them. Anthropic labeled this kind of activity "the work around the work." The finding came from a May 2026 sample of sessions in Claude Cowork, Anthropic's chat-based agentic tool, and it was the headline result of Anthropic's article "How people are using Claude Cowork."